**`is_error`, `isError` and `IsError`: one field, three spellings**

`is_error` is spelled `isError` in the Java and PHP SDKs and `IsError` in the C# and Go SDKs. In Claude Managed Agents (beta) sessions with async tools, the server sets this field to `true` on the result that it writes to close a tool call. The kind of call determines the event that carries the result. A built-in tool call is closed with `agent.tool_result`, and an MCP tool call is closed with `agent.mcp_tool_result`.